**Can I just allowlist shell commands broadly so hill-climbing never asks me anything?**

*It feels like a convenience setting, so wider seems easier.*

It is more than a convenience setting. In `/claude-api hillclimb`, the allowlist entry that lets the eval runner launch without a permission prompt is the security boundary of the whole loop. Anything that the allowed command executes runs under your standing approval, including in rounds that nobody is watching. Two practices follow. Limit the entry to the one runner command and nothing wider. Also keep the runner's dependencies pinned with a lockfile and installed through `npm ci`.